The guided GitHub Enterprise Server (GHES) setup for Claude Code, available on Team and Enterprise plans, collects a few connection details. It asks for a display name, limited to 20 characters, and the GHES hostname, such as `github.example.com`. A further optional field accepts a pasted CA certificate, for instances that use a self-signed or private certificate authority.